Analyzing molecular properties and predicting drug interactions can occupy a workflow for upwards of several hours, so Amazon's healthcare and life sciences customers wanted to check status rather than retry. Amazon's large enterprise customers, building internal automation platforms, wanted concurrent dispatch and late retrieval of results without having to create their own notification systems backed by webhooks. Both needs were among the use cases that motivated tasks in the Model Context Protocol (MCP), proposed in SEP-1686 on 2025-10-20.